A brand designer at a small coffee company wants Claude to follow the company's style rules every time it makes a document. He has a page of written guidelines, a short Python script and an Excel template, and he doesn't know how to package them.

The Claude Skills Cookbook describes a custom skill, a package of instructions, code and resources built for one specialized workflow, as a folder with this layout:

```
my_skill/
├── SKILL.md           # Required: Instructions for Claude
├── scripts/           # Optional: Python/JS code
│   └── processor.py
└── resources/         # Optional: Templates, data
    └── template.xlsx
```

Only `SKILL.md` is required, and his written guidelines belong there as instructions for Claude. His script goes in the optional `scripts/` directory, which holds Python or JS code, and his template goes in the optional `resources/` directory for templates and data. Notebook 3, `03_skills_custom_development.ipynb`, covers custom skills in more depth.